To keep her team on track, an engineering manager wrote a small script that subtracts 75 days from the expected Model Context Protocol (MCP) release date and posts the result as the cutoff for getting proposals in. She is unsure whether 2.5 months really means 75 days.

The computed date should not be treated as the deadline. SEP-3398, the MCP process proposal accepted on 2026-10-14, expresses all release milestones in calendar months before release, including half-month intervals such as 2.5 months for the soft freeze (when review closes and scope is frozen) and 1.5 months for SDK betas. These offsets set planning targets. The published release calendar is what defines the exact dates and deadlines. Her script is fine for a rough forecast, but the team's reminders should carry the dates from that calendar.